# Worked Example: Will Claude Resize This Image?

Anthropic's vision coordinates guide, under "Resize your image before uploading", provides a reference implementation, `resized_size(width, height, max_edge, max_tokens)`. It computes the exact size Claude resizes an image to before padding, and it returns the dimensions unchanged when the image already fits. Its Python fit test is this:

```python
def fits(w: int, h: int) -> bool:
    return (
        math.ceil(w / 28) * 28 <= max_edge
        and math.ceil(h / 28) * 28 <= max_edge
        and count_image_tokens(w, h) <= max_tokens
    )
```

Here `count_image_tokens(w, h)` is `math.ceil(w / 28) * math.ceil(h / 28)`, one visual token per 28×28-pixel patch. The Claude Cookbook zoom tool supplies the default limits as `MAX_EDGE = 2576` and `MAX_TOKENS = 4784`, which suit high-resolution-tier models such as claude-fable-5. For a standard-tier model, both constants become 1568.

**Case 1: a 1325×777 chart.** The width needs 48 patches and the height needs 28. Rounded up to multiples of 28, the sides are 1344 and 784, and the cost is 48 × 28 = 1344 visual tokens. Those numbers pass on both tiers, so `resized_size()` returns `(1325, 777)`.

**Case 2: a 1568×1568 square.** Each side is 56 patches, for 3136 visual tokens. The edge test passes on both tiers. The token test passes against 4784 and fails against 1568, so the image is unchanged with high-resolution constants and gets a smaller size with standard-tier constants.

**Case 3: a 1569×100 strip.** The width rounds up to 1596, which exceeds the standard-tier edge limit of 1568, although the strip costs only 57 × 4 = 228 tokens. It fits the high-resolution tier as it is.